**When the procedure includes a script and a schema**

An energy analytics startup wants Claude to validate meter readings. A new analyst would get a written walkthrough, a validation script and the database schema. The developer tried to squeeze all three into a prompt, including a prose description of what the script does.

Agent Skills go beyond what prompts alone can provide because they use Claude's virtual machine environment. Claude operates in a VM with filesystem access, so a Skill exists as a directory containing instructions, executable code and reference materials. It is organized like an onboarding guide for a new team member.

The developer creates one directory for the Skill. The walkthrough goes in `SKILL.md`, the main instructions file. The validation script is bundled as executable code, which Claude runs using bash. The schema sits beside them as reference material, which Claude accesses only when it is referenced.